**When the full skill instructions enter context**

Under the open Agent Skills format, an agent starts out holding only the name and description of each skill. A match between the current task and one of those descriptions is what causes the agent to bring that skill's complete `SKILL.md` instructions into its context. Among the three stages of progressive disclosure (the staged loading of skills), this middle step is named activation.